A 30-second pause followed by a single retry is the prescribed response when PayPal rate-limits a `list_transactions` call for merchant transactions. Should the block persist, Claude tells the owner: "PayPal is rate-limited. Would you like to switch to QuickBooks or Square instead, or I can continue with historical data I already pulled?" This handling is written into the content-strategy skill, which builds 30-day content briefs in Anthropic's Small Business plugin.